Luis is building a Model Context Protocol (MCP) client that fulfils servers' model requests with the Gemini API. A server sends a request insisting that the model call a tool, and he needs the closest Gemini setting.

The request is `sampling/createMessage`, the sampling method through which a server obtains model output from the client. Proposal SEP-1577 (created 2025-09-30) gave it a `toolChoice` param whose `mode` is `"auto"`, `"required"` or `"none"`. The server sent:

```typescript
toolChoice: { mode: "required" }
```

SEP-1577 noted that the Gemini API's function calling modes include an `ANY` value that should match `required`. Luis translates `"required"` to `ANY` in his adapter. His client also declares the `sampling.tools` capability, without which `toolChoice` causes an error. The note comes from a Final proposal kept as a historical record, so he verifies the modes in the current MCP specification.